**Requesting the second page of users**

After a first batch of users from the Claude Compliance API reports `"has_more": true`, the follow-up request repeats the URL and adds the token exactly as received:

```bash
curl --fail-with-body -sS -G \
  "https://api.anthropic.com/v1/compliance/organizations/91012d09-e48b-438e-a489-1bebfd8fa6f9/users" \
  -H "x-api-key: $ANTHROPIC_COMPLIANCE_ACCESS_KEY" \
  -H "anthropic-version: 2026-10-21" \
  --data-urlencode "page=page_8aW5kZXgicG9zaXRpb25fdG9rZW5fOTE0"
```

Stop once `has_more` turns `false`. Unlike the Activity Feed, which uses `before_id`/`after_id` cursors, directory endpoints such as List organizations and List organization users supply this token as `next_page`.